Five museum staff members need a concept for next spring's exhibition. Their ideas are scattered across emails and private notebooks, and the curator wants one place where everybody can contribute and an AI assistant can join in too.

Claude Whiteboards fits that goal. It is a beta feature of Claude that lets a team brainstorm together with Claude on one shared board. Anthropic's changelog entry of November 10, 2026 lists the product as Claude and the feature as Artifacts.

Both the people and Claude work on the same board. The announcement's illustration shows this arrangement: two sticky notes on a shared whiteboard, one by a person named Theo and one by Claude, with reaction stickers. The curator's group would brainstorm exhibition concepts the same way, with staff and Claude on a single board.